Suppose an online store wants refund requests labeled quickly, labeled correctly and labeled cheaply. Those three wishes are the factors that decide which Claude model should route its tickets: response time, accuracy and cost. They trade off against each other, so the store weighs them before it picks a model ID for its Claude API calls. If the task is simple, high-volume classification, the weighing points to Claude Haiku 5.5. A problem that demands complex reasoning may justify moving up to the larger Sonnet model.